A webinar producer asks her contractor for a bot that picks up the camera feed of each person as they enter the session. The contractor finds the pattern in the Zoom plugin's video-sdk/linux skill (anthropics/knowledge-work-plugins), written for the Zoom Video SDK for Linux. The delegate callback `onUserJoin` receives a list of users, an `IVideoSDKVector<IZoomVideoSDKUser*>*`, so the code loops over it with `GetCount()` and `GetItem(i)`. For each user it takes the video pipe and subscribes at 720p.

```cpp
virtual void onUserJoin(IZoomVideoSDKUserHelper* pUserHelper, 
                       IVideoSDKVector<IZoomVideoSDKUser*>* userList) override {
    int count = userList->GetCount();
    for (int i = 0; i < count; i++) {
        IZoomVideoSDKUser* user = userList->GetItem(i);
        user->GetVideoPipe()->subscribe(ZoomVideoSDKResolution_720P, videoDelegate);
    }
}
```

The second argument, `videoDelegate`, is the object that receives the frames. Elsewhere the skill passes a class derived from `IZoomVideoSDKRawDataPipeDelegate` in that position.